Luca builds internal dashboards and has been handed captured traffic from his team's self-hosted sandbox machines. He needs to know the shape of the replies to the check-in calls before he writes a parser. Those calls go to the Claude API's Record Heartbeat endpoint, `POST /v1/environments/{environment_id}/work/{work_id}/heartbeat`, and the reply is a `BetaSelfHostedWorkHeartbeatResponse` object with five fields. An example 200 response with placeholder values looks like this:

```json
{
  "last_heartbeat": "last_heartbeat",
  "lease_extended": true,
  "state": "queued",
  "ttl_seconds": 0,
  "type": "work_heartbeat"
}
```

The `type` is `"work_heartbeat"`. The string `last_heartbeat` holds the latest heartbeat time, the boolean `lease_extended` says whether the lease was extended, `state` gives the work item's current state, and the number `ttl_seconds` is the lease's effective TTL. The pre-built environment worker in the SDKs and CLI makes these calls automatically.